While planning a release assistant that runs builds for a mobile game, a developer assumes that Anthropic hosts the terminal and stops runaway jobs. She leaves both out of her design.

With the bash tool (`bash_20250124`) on the Claude API, the split is different. Claude's part is choosing the command, which it returns in a `tool_use` block. It executes nothing. Her application is responsible for three further things:

- **The shell process.** It starts a long-lived bash process and runs each command there.
- **The timeout.** When a build hangs, her code kills the shell and its child processes, then restarts the session.
- **The safety checks.** Her code decides which commands and operators are permitted, and isolates the session in a container or virtual machine.

After running a command, the application sends the output to Claude in a `tool_result` block.